**How a new `claude-agent-sdk` version gets started**

Either of two events can set off a new version of the `claude-agent-sdk` package on PyPI. One is a bump of the bundled CLI version, which releases automatically. The other is a person starting a run by hand in the GitHub Actions UI of anthropics/claude-agent-sdk-python. Whichever trigger begins a release of the Claude Agent SDK for Python, the work is handed to one reusable GitHub Actions workflow named `build-and-publish.yml`.